**Troubleshooting risk detection email on self-hosted Claude Managed Agents**

Risk detection sends its alerts through an SMTP server configured with the `mail` settings. The symptoms below each trace back to a specific setting.

**The server stopped starting after you edited the `mail` block.**
Check first for a missing required value. Once any `mail` setting apart from the password is set, startup needs `mail.host`, `mail.from` and `mail.recipients` together, and the server supplies no default for any of them. Then look at the port. A `mail.port` of `465` also blocks startup, because STARTTLS is the only way the server connects. On Docker Compose, `docker compose logs migrate cma-server` is the command to run when the service doesn't show `healthy`.

**The server can't send email.**
Compare `mail.username` with `mail.password`. The first is the name used to sign in to the SMTP server, and the second is its password, set as `CMA_MAIL__PASSWORD`. With only one of the pair configured, sending is impossible. Provide both, or remove both if the SMTP server needs no sign-in.

**Alerts arrive, but they contain no link.**
`console.url` (`CMA_CONSOLE__URL`) is probably unset. It holds the address where people open the console on your server, it has no default, and alerts have nothing to link to without it.

To test delivery on Kubernetes, send a message to a recipient's address:

```bash
kubectl -n cma-server exec deployment/cma-server -- /usr/local/bin/cma-server check-mail \
  -config /etc/cma-server/config.yaml -to user@example.com
```

The output says whether the SMTP server accepted the email.